**Getting the rest of a legacy cost report**

One page of the legacy Claude API cost report holds at most `limit` time buckets, so a longer report takes several requests. A response signals remaining results with `"has_more": true` and supplies an opaque token, which the following request sends back as `page`:

```bash
curl -G https://api.anthropic.com/v1/organizations/cost_report \
    -H 'anthropic-version: 2026-10-21' \
    -H "Authorization: Bearer $ANTHROPIC_API_KEY" \
    -d 'starting_at=2024-10-30T23:58:27.427722Z' \
    -d 'page=page_MjAyNS0wNS0xNFQwMDowMDowMFo='
```

The token comes from the `next_page` field of the previous Get Cost Report response. `GET /v1/organizations/analytics/cost` is the recommended endpoint for new integrations.